**A blank job list after the connection drops**

Field inspectors use a tablet app that analyzes building reports, often on patchy networks. After a dropout the app reconnects, but its list of background jobs is empty or stale.

Each job is a workflow run in Claude Managed Agents (beta): one execution of a program that the agent wrote to run many agents. The session's event stream doesn't replay anything, and a new connection delivers only events emitted after it opened. No endpoint lists runs either.

The app rebuilds its list from the session's past events:

1. List the events with a `types` filter (`types[]` in curl), one entry for each event type, such as `workflow_run.created` and `workflow_run.status_ended`.
2. Pass each response's `next_page` as `page` in the next request.
3. Stop when `next_page` is missing or `null`, which is `None` in the Python SDK.